# Decision guide: foreground or background for a Bash tool call

The built-in `Bash` tool in Claude Code executes a command. For anyone inspecting tool calls in the Python Agent SDK, its input has one required key, the `command` string, and three optional ones: `timeout` in milliseconds, a clear and concise `description` of 5-10 words, and the boolean `run_in_background`.

The meaning of `timeout` depends on the mode.

| | Foreground | `run_in_background` true (Claude Code v2.1.285 or later) |
| :- | :- | :- |
| Role of `timeout` | Command timeout | Background time limit |
| Upper bound | 600000 ms by default | 7200000 ms unless raised |

**A command that finishes within ten minutes** fits under the default foreground ceiling.

**A command that needs longer** gains nothing from a larger foreground value under the default cap. A request for 900000 ms is clamped to 600000 ms. Background mode has room for it:

```python
{
    "command": "make test",
    "timeout": 3600000,
    "description": "Run the full test suite in background",
    "run_in_background": True,
}
```

**A background command with no `timeout`** receives a limit of 1800000 ms, or thirty minutes, on Claude Code v2.1.285 or later. An hour-long job therefore needs an explicit value like the one above.

**A command whose error messages matter** calls for attention to the output keys. The tool merges the command's standard output and standard error into a single interleaved stream and places it in `stdout`. The `stderr` key is reserved for notices that the tool adds on its own account, so code that wants the command's error text has to read `stdout`.